No commissions, along with the chance to earn rebates on every stock and ETF options contract traded, are the cost terms stated for users of one investing connector for Claude. Both claims come from the listing for Public Holdings in the Claude marketplace. That connector gives Claude users direct access to their Public investment portfolio.